For an MCP connection over stdio, WebSocket, or a future transport, the HTTP authorization spec does not directly apply, because the Model Context Protocol currently defines authorization at the level of the HTTP transport. Where credentials travel also shifts as transports change, which ties the question to the Transports Working Group. Patterns for these cases are taken up by the MCP Authorization Interest Group as credentials for non-HTTP transports.